**`EnterWorktree` on the self-hosted runner**

`EnterWorktree` became stricter on the Claude Code self-hosted runner in version 2.1.352 (December 17, 2026), a breaking change. With workspace trust, it began refusing a submodule, or any repository that the session didn't start with. Two alternatives exist: use `cd`, or add this flag in your wrapper:

```
--add-dir <path>
```